**Q: A teammate told me that Astronomer Data Agents is Airflow-only and has nothing for dbt users. Is that so?**

Your teammate is mistaken. Astronomer Data Agents, a plugin in the Claude marketplace, is described as a data engineering toolkit for Apache Airflow and Astronomer, but its listing also says that it integrates with dbt. The integration goes through Cosmos, and the listing gives its purpose as analytics engineering workflows. Alongside the dbt integration, the listing says the plugin supports 25+ warehouse backends, with Snowflake, BigQuery, and PostgreSQL among them.